**Could someone show me working Python for starting a Claude Managed Agents session with persistent memory? I've got my agent, environment and store objects but don't know the dict shape.**

Pass the store, a public beta collection of text files that outlives sessions, as one entry in `resources` when the session is created:

```python
session = client.beta.sessions.create(
    agent=agent.id,
    environment_id=environment.id,
    resources=[
        {
            "type": "memory_store",
            "memory_store_id": store.id,
            "access": "read_write",
            "instructions": "User preferences and project context. Check before starting any task.",
        }
    ],
)
```

Two keys are required: `type`, which is `"memory_store"`, and `memory_store_id`, the `memstore_...` ID. You may drop `access`, which defaults to `"read_write"`, and `instructions`, which holds session-specific guidance of up to 4,096 characters. This is a session call, so it uses the `managed-agents-2026-04-01` beta header.